**Design note: an AI tutor on the Messages API (mid-2024 behavior)**

This note sketches a tutoring chatbot using the behavior recorded in the Claude Cookbook guide on retrieval augmented generation, published July 2, 2024. Its limits and techniques date from the Claude 3 era.

**Capabilities.** The tutor rests on two of Claude's key capabilities for interactive, personalized systems. Question answering drives the conversation, as it would for a customer support bot. Text analysis picks up a student's sentiment and preferences, which supports personalization.

**Images.** Students may submit photos of worksheets. At that time the Messages API took as many as 20 images in one request, whereas the claude.ai interface took at most 5 per turn. A set of 12 worksheet photos therefore fit into a single API request but not into a single claude.ai turn.

**Streaming.** The client reads the reply as a sequence of events. It waits for `message_start`, then handles each content block through its start, delta and stop events. After the blocks it receives `message_delta` events, and it treats `message_stop` as the end. Because ping events could be scattered anywhere in the stream, the handler does not assume that the next event is always the next structural one.

**Response shaping.** To guide how an answer opens, the design uses pre-filling as described for Claude 3-era models. The application adds a message with the `"assistant"` role and writes the desired opening text into its `content` parameter, which influences what Claude produces.